Multi-week expeditions produce enormous chats in a trekking-itinerary app, so the app replaces older turns with a summary and keeps the latest ones. The founder fears that preserving Claude's reasoning means rebuilding this whole mechanism.

No rewrite is required. The Claude API's prefix check verifies that the conversation before a replayed `thinking` block is unchanged, and this keep-tail compaction changes it. Keep-tail and background compaction have no append-only client-side form, one that only adds to the history, without on-demand compaction, which is the `compact-2026-09-04` beta.

Adopting that beta is one path. The other is to measure the scheme the app already has, choose `error` or `drop_block` for `thinking.block_binding.prefix_mismatch_behavior`, and record the decision. `"error"` makes edits loud, while `"drop_block"` drops the affected blocks and lets the request succeed.